**Will decisions made only in Claude's thinking reach the summarizer?**

*Much of my agent's planning lives in thinking blocks rather than visible replies. I want to write my own summary prompt, but a colleague says that hides the thinking from the summarizer.*

Your colleague is describing threshold compaction, a different form. With custom instructions on models with preserved thinking (where replayed thinking blocks are checked against the conversation before them), threshold compaction leaves earlier thinking out. On-demand compaction on the Claude API (beta `compact-2026-09-04`) does not: its summarizer reads the whole conversation, earlier thinking included, whether or not you supply `instructions`. Remember that custom `instructions` replace the server's summarization prompt whole, so include a request for text only and no tool call.